The `dream` resource is returned in full on creating a Claude Managed Agents dream, a memory-reorganizing job in research preview on the Claude API. Its ID begins with `drm_`, its status is `pending`, `outputs` is empty, usage counters are 0, and `model` is an object:

```json
{
  "type": "dream",
  "id": "drm_01AbCDefGhIjKlMnOpQrStUv",
  "status": "pending",
  "inputs": [
    { "type": "memory_store", "memory_store_id": "memstore_01Hx..." },
    { "type": "sessions", "session_ids": ["sesn_01...", "sesn_02..."] }
  ],
  "outputs": [],
  "model": { "id": "claude-opus-5-6" },
  "instructions": "Focus on coding-style preferences; ignore one-off debugging notes.",
  "session_id": null,
  "created_at": "2026-04-29T17:04:10Z",
  "ended_at": null,
  "archived_at": null,
  "usage": {
    "input_tokens": 0,
    "output_tokens": 0,
    "cache_read_input_tokens": 0,
    "cache_creation_input_tokens": 0
  },
  "error": null
}
```